**Microsoft Foundry and SDK interceptors: limited to certain models?**

*Pretty sure I heard that interceptors are still beta on partner clouds, or only work with the newest Claude models. We call the Messages API through Microsoft Foundry.*

Neither limit applies. Anthropic SDK middleware, also called an interceptor hook, has the status Available for the Messages API on Microsoft Foundry, with all models. Three other platforms share that entry: Amazon Bedrock, Amazon Bedrock (bedrock-runtime), and Claude Models on Google Cloud (Google managed). The beta label you heard about may come from Managed Agents, where middleware support is in beta. That support is listed for a different group of platforms: the Claude API, Claude Platform on AWS and Claude Models on Google Cloud (Anthropic managed).